**429 Rate Limit from the Zoom REST API**

429 Rate Limit means too many requests were sent, according to the Zoom plugin's "User and Meeting Creation Chain" guide in the anthropics/knowledge-work-plugins repository. The guide's remedy is to implement backoff and to batch operations, and its best practices specify exponential backoff, in which the wait between retries grows after each failure. Its `createMeetingForUser` example, which schedules a meeting for a user, detects the status this way:

```javascript
if (error.response?.status === 429) {
  throw new Error('Rate limit exceeded. Try again later.');
}
```